# How to set up the Managed Agents TypeScript MCP server by hand (stdio)

These steps register the quickstart in `managed-agents/mcp-server-typescript` (anthropics/claude-quickstarts) as a local MCP server. Claude Desktop and Claude Code use this path: they connect over stdio to a local process whose entrypoint is `src/server.ts`. A claude.ai custom connector takes a different route, Streamable HTTP with a deployed URL and bearer token through `src/server-http.ts`.

**Prerequisites**

- Bun.
- The `ant` CLI, version 2.0 or later: `brew install anthropics/tap/ant`.
- `@anthropic-ai/sdk` ≥ 1.0.0.
- Anthropic authentication, either a one-time `ant auth login` or an API key from platform.claude.com stored in `.env` as `ANTHROPIC_API_KEY`.

**1. Confirm that the workspace has agents.** This quickstart ships no `agents/` directory and no `setup.sh`, because it drives agents that already exist in your workspace. If there are none yet, run `./agents/setup.sh` in a sibling quickstart such as `../slack` or `../chat-sdk` first.

**2. Install dependencies.**

```bash
cd managed-agents/mcp-server-typescript
bun install
```

**3. Authenticate, create the environment and register the server.**

```bash
ant auth login            # or put ANTHROPIC_API_KEY in .env (cp .env.example .env)
printf 'CLAUDE_ENVIRONMENT_ID=%s\n' \
  "$(ant beta:environments create --transform id --raw-output < environment.yaml)" >> .env
claude mcp add managed-agents -- bun --env-file="$PWD/.env" run "$PWD/src/server.ts"
```

The middle command builds an environment from `environment.yaml` and appends its ID to `.env` under the name `CLAUDE_ENVIRONMENT_ID`. An environment is what sessions boot from, and it is the only resource this quickstart creates. The last command registers the server under the name `managed-agents`, launching it with Bun, the `.env` file and the stdio entrypoint.